# How to gather feedback sources for analysis in Claude

Before the Claude app can look for patterns in customer feedback, it needs access to that feedback and a clear set of questions.

**1. Connect your support tool.** Connectors give Claude access to the tools where support and feedback data lives. For Intercom, open Settings > Connectors, find the Intercom connector and enable it. You can then ask Claude to pull conversations from a period you choose, such as the past 90 days.

**2. Upload everything else.** Some feedback sits outside connected tools: NPS (Net Promoter Score) survey responses in a CSV file, interview transcripts as PDFs, feedback forms and user research notes. Click the (+) button in the chat bar to browse your files, or drag and drop them into the chat box area.

**3. Skip the cleanup.** There is no need to arrange feedback into perfect columns first. Claude handles mixed formats, incomplete fields, typos and handwritten notes that you have transcribed. Spend the time on collecting comprehensive feedback instead.

**4. Name the sources and the questions.** A strong prompt says what to read and what you want to learn:

```text
Pull all Intercom conversations from the past 90 days. I'm also uploading
our Q2 NPS responses (CSV) and notes from six user interviews (PDFs).

- What issues keep showing up across different feedback sources?
- When people ask for different things, are they pointing to the same
  underlying need?
- Which complaints seem most urgent based on how users describe them?
- What's worth prioritizing vs what's noise?
```

The first two sentences tie the request to the connector and the uploads, and the four questions direct the analysis.